A Free, Pro, or Max user who wants to pick Claude Haiku 4.5 in chat, Claude Cowork, or Claude Design has had no way to do so since October 29, 2026. Expanding the extra options in the model selector doesn't help, because Haiku 4.5 stopped being selectable under "More models" on that date and Claude Haiku 5.5 replaced it.